One new regulation affects four of a company's policies, and the regulatory counsel would like all four fixes in a single request, then pushed into the live documents after sign-off.

The `/policy-redraft` skill, from the regulatory-legal plugin in Anthropic's claude-for-legal repository, covers neither part. Its rule is "One gap, one policy, one memo", so it does not produce multi-policy redrafts, and each memo he gets will address a single policy. It also does not produce the "apply" workflow; applying a redraft remains the policy owner's action.

The skill's file mentions two commands for these needs and describes each as a future skill: `:package`, for multi-policy fan-out, and `:apply`, which would come with an approval gate.